Reviewing an install request, the Slack admin of a game studio stops at a permission that seems to let Claude enter channels by itself. She pictures it wandering into the private channel where an unannounced title is discussed.

The permission is `channels:join`, a scope requested by the Claude app for Claude Tag, and it is narrower than that. It lets Claude add itself to a public channel in three cases: a member selects one of its suggested-channel buttons, a member approves a message Claude drafted in a direct message for that channel, or the channel's name matches an auto-join channel pattern that an admin set. Claude cannot join private channels this way, so this scope gives it no route into the studio's private channel.